People often describe the Claude Sonnet they want instead of giving a version number: the newest one, the latest one, or the cheapest one. On the Claude API every such attribute phrasing leads to Claude Sonnet 5.6. So does asking for a "balanced" Claude model or simply saying "sonnet". The identifier in each case is `claude-sonnet-5-6`.